**Seven named providers for embeddings, language models and rerankers**

Anthropic, Cohere, Google, Jina, Mistral, OpenAI and Voyage are among the providers whose models can serve in one agent memory system, where the model types involved are embedders, language models and rerankers. Support for these providers is listed for GoodMem, the plugin in the Claude plugin marketplace that offers storage, retrieval and semantic search for AI agents.